**Q: We're measuring how long it takes until something happens, like disease progression. How would a protocol from the clinical-trial-protocol skill analyze that?**

That is a time-to-event endpoint. When it is the primary efficacy endpoint, Anthropic's clinical-trial-protocol skill, found in the anthropics/healthcare repository, specifies Cox regression:

```
h(t) = h0(t) × exp(Treatment + [Covariates])
```

Here `h(t)` is the hazard at time t and `h0(t)` is the baseline hazard. The protocol reports the hazard ratio (HR) with a 95% confidence interval, a p-value, Kaplan-Meier curves, a log-rank test and the median time-to-event. The proportional hazards assumption is checked using Schoenfeld residuals.